Article 50 of the EU AI Act is something that anyone deploying Claude in their own product should assess independently. Anthropic has signed the Act's Article 50(2) Code of Practice on Transparency of AI-Generated Content and marks output from supported Claude models, but builders should still work out for themselves what Article 50 requires of their own products and services.